**Comparison: Claude Tag at Kikoff and NavigateAI**

Kikoff and NavigateAI are both case studies in Anthropic's Claude Tag guide for startups, dated November 13, 2026. Each uses Claude Tag, which puts Claude in Slack channels, for triage.

| | Kikoff | NavigateAI |
|---|---|---|
| Business | Fintech that helps consumers build credit, solve liquidity needs and achieve financial security | AI copilots for construction field teams |
| Deployment | First responder in triage channels across the company | About 90 channels |
| Work | Release watching, failed builds, exceptions, employee reports, support tickets | Alert triage, bug bashes, quick feature building, support escalations |

**Kikoff.** Claude decides what to watch after each release in #deploys and flags anything the release broke. It explains failed builds in #alerts-ci and proposes fixes as draft pull requests (PRs). It takes the first pass on Sentry exceptions and crashes in #alerts-sentry-backend and on tickets in #support, and in #dog-fooding it investigates what employees flag and tags the owner. At first Claude contributed only when mentioned, and the biggest wins arrived after the team let it jump in on its own. When sign-up broke, Claude traced the failure to a backend change, sized the impact, named the owning team and opened a draft PR so the app would fail softly meanwhile. Engineering manager Alex Dejeu said, "One person can only personally manage so much context, Claude Tag helps us organize and own some context, and we manage the outcomes."

**NavigateAI.** As of the guide's date, Claude had opened about 223 PRs from Slack threads since June, and 134 had merged, with a median of two hours from open to merge. Head of engineering Mike Chen recalled a load issue that seemed to come from a customer whose calls were failing. With access to many other data sources, Claude found that an uninstrumented internal cron job running at the same time was responsible.